# A Pairing Session: First Use of `ant apply`

Ines is setting up her first agent on Claude Managed Agents, Anthropic's hosted agent service. Ravi has done it before.

**Ines:** I was going to create everything with the SDK.

**Ravi:** Check `ant --version` first. From 2.18.0 on, `ant apply` is the main route. The SDK is the fallback for when `ant` is declined or can't be installed, and then it's a one-time script: `environments.create()`, then `agents.create()`, then save the IDs.

**Ines:** Mine is new enough. Can I run `ant apply .`?

**Ravi:** No. A directory argument gets walked, and whatever resembles a resource is created. This repo contains a Claude Code plugin whose `agents/*.md` and `skills/*/SKILL.md` files you've never opened. List your two files, and preview first.

```sh
ant apply --dry-run -v agents/triage.md environments/triage.yaml
ant apply agents/triage.md environments/triage.yaml
```

**Ines:** What does the first line do?

**Ravi:** It prints the full plan with every field and modifies nothing. If the plan creates or changes something you didn't write, stop and ask before continuing.

**Ines:** When my coding agent tried the second line, it printed the plan and quit.

**Ravi:** Its shell has no terminal, so `ant apply` only applies with `--yes`. That flag stands for your approval, so the agent shows you the dry run and adds it after you agree. It should never reach for `--force` or `--prune` by itself either.

**Ines:** And when I rewrite the system prompt tomorrow?

**Ravi:** Run the second line again, and it updates the agent. Commit `claude-lock.json` along with the files, because it holds the IDs. Without it, the next apply makes duplicates.